**After a refusal in the beta Claude Messages API I have an `available_on_other_model` token. Can I keep just the first block of the refused turn and let the fallback model finish from there?**

The token, an opaque value in `stop_details.resumption` that lets another model take over the turn, has two defined uses, and keeping a subset is neither of them. To continue the turn on the fallback model, end `messages` in all of the complete blocks of that turn. To start the turn again, send none of them.

In both cases, set `model` to a permitted fallback target of the model that refused, omit `fallbacks`, and set `resumption` to `{"type": "enabled", "token": "..."}` with your token. You have 5 minutes from the refusal before it expires.